**Q: I'm reworking our skills on a separate branch. Will a Managed Agents session see my branch's skills, or does it always use whatever is on main?**

It sees the skills on the ref you check out. Repository skill discovery in Claude Managed Agents (beta `managed-agents-2026-04-01`) follows the `checkout` value of the session's `github_repository` resource, so a branch with different skills yields different skills.

A resource with `"checkout": {"type": "branch", "name": "main"}` gives the agent the skills under `.claude/skills/` on `main`. Put your own branch in `name`, and a new session gets that branch's skills, because the scan runs on the checked-out repository at session start. `checkout` can also pin a commit. Discovery is available only on Anthropic-hosted `anthropic_cloud` environments.